A 0 in the spend column of a **This table** export from Claude for Government tenant analytics is how that file represents usage on Anthropic-managed tiers, since estimated spend covers self-managed tiers. The estimate itself is the one that the other files from the tenant admin portal's beta **Analytics** page report as `estimated_spend_usd_before_discounts`. In **This table**, the column goes by the shorter name `estimated_spend_usd`.